A project lives on GitLab, Bitbucket, or Azure DevOps, yet Claude Code prints a message about GitHub or its CLI, `gh`. A github.com remote in the clone can explain that, because its presence makes the `/ship` and `/steward` commands handle the checkout as a GitHub one. Running `git remote -v` in the shell shows whether such a remote exists. Delete it only when it isn't needed, with a command such as `git remote remove upstream`.